`ending_at` is conditionally required in Claude Platform's Usage and Cost Analytics API (beta): it must be present whenever `time_bucket_width` is set. Its partner `starting_at` is mandatory on every request. Together they define a range of at most 31 days, which shrinks to 24 hours when the bucket width is `1m`. Longer periods need to be split across several requests. The start must also be on or after 2026-01-01 and within the last 456 days.